A freelance developer building a sign-up flow for a yoga studio keeps receiving extra requests from the client, and her sessions with Claude Code keep growing until she cannot tell what works.

Anthropic's guide "How to scale agentic coding across your engineering organization" advises a stricter rhythm. Run tests after each step and review the changes before proceeding. Claude Code can help analyze the test results, but scope should expand only once current functionality works. New requirements enter gradually, with tests written first and code implemented to pass them, which prevents scope creep and maintains quality.

The guide favors focused commands over requesting everything at once. Its example is a pair, sent in order:

```
write tests for user registration
```

```
implement the registration logic to pass these tests
```

Each later client request would get the same treatment after registration passes.